Full price once, then a lower price on the repeated part: that billing pattern appears when a TypeScript program asks the Claude API several questions about one long style guide. The opening question pays the normal rate for the guide. Follow-up questions that resend the same guide pay a reduced rate for it, and the reduction covers only the text that was cached. The feature responsible is prompt caching, enabled through `cache_control`. Savings on the cached text are often summarized as roughly 90%, which is an approximation, because each model has its own price for reading from the cache.